**Who makes the stop call in the sandbox-per-session pattern?**

When a Python host process claims self-hosted Claude Managed Agents (beta) work and starts a fresh sandbox for each session, the stop call belongs to the sandbox that was launched. The host's poller only claims sessions from the queue and hands them to your launcher. You express that division with one keyword argument when creating the poller on an `AsyncAnthropic` client:

```python
client.beta.environments.work.poller(
    environment_id=environment_id,
    environment_key=environment_key,
    auto_stop=False,
)
```

The argument is `auto_stop`, and this pattern calls for the value `False`.